**Quick check from a beginner: does adding a `role: "system"` message partway through a conversation turn prompt caching on?**

It doesn't. On supported models such as Claude Opus 5.6, the Claude Messages API lets you append a mid-conversation system message instead of editing the top-level `system` field, which leaves an existing cached prefix unchanged. The message creates no cache entry on its own.

Caching occurs only when the request includes `cache_control`, in one of two forms: the top-level automatic caching field, or an explicit breakpoint on a content block, written as `"cache_control": { "type": "ephemeral" }`. A request with neither has no cache savings for the system message to preserve, so enable caching first.